Callum is drafting a novel set on an invented island, and he works on it in a Claude Cowork project, a workspace with its own files, instructions, and memory. He also chats with Claude about everyday things like travel plans and cooking. He wants the made-up geography and his real-life conversations kept apart.

By default they aren't fully apart: a classic Cowork project shares memory with the user's chats outside of projects. The setting that controls this is "Use account memory". To keep the novel's memory separate, Callum opens the project's page, finds Memory, and turns off "Use account memory".

This setting concerns the link between the project and chats outside projects. Between projects there is already a boundary, since what Claude learns in one project doesn't carry over to other projects.